An architect evaluating the `anthropic` gem for a company's Ruby services asks whether it will force a particular HTTP library on them. It won't. The Anthropic Ruby SDK's runtime tier, the code under `lib/anthropic/internal/**`, stays provider-agnostic and dependency-free. The gem ships its own Net::HTTP transport, its own multipart writer and its own SSE (server-sent events) decoder, so that it can stream in both directions without pinning an HTTP stack on applications.

She also wants to know where cloud-specific formats are handled, since her team calls Claude through Bedrock. Provider-specific decoding is kept out of the runtime tier. Bedrock's binary event-stream decoding, for example, lives in `helpers/bedrock/` and is applied from that client's `provider_middleware`.